After a heartbeat is posted to `/v1/environments/{environment_id}/work/{work_id}/heartbeat` on the Claude API (Record Heartbeat, in beta), the reply describes the self-hosted work item and its lease. It gives the time of the most recent recorded heartbeat in `last_heartbeat`, whether the lease was extended in `lease_extended`, the work item's current state in `state`, and the effective TTL in `ttl_seconds`. A fifth field, `type`, is set to `"work_heartbeat"`. The object carrying these fields is named `BetaSelfHostedWorkHeartbeatResponse`.